SEP-991, created on 2025-07-07, considered four alternatives before choosing OAuth Client ID Metadata Documents (HTTPS URLs as client IDs) for the Model Context Protocol. Enhanced Dynamic Client Registration with software statements is more complex and needs JWKS hosting and JWT signing. Mandatory pre-registration gives developers and users a poor experience in MCP's distributed ecosystem. Mutual TLS requires trusting a client certificate authority, which is impractical in an open ecosystem. Keeping the status quo would continue the existing pain points for server implementers.